Can someone who lists the credentials in a vault on Claude Platform on AWS see the secret values? No. Credential secret fields can be written but are never sent back in a read. The principal can call `GET /v1/vaults/{id}/credentials` for the list and `GET /v1/vaults/{id}/credentials/{id}` for one credential, and neither response exposes a secret. The AWS IAM permission that allows both calls is `aws-external-anthropic:GetVault`.